**Two destinations, often two tokens from your identity provider**

A back end that bills customers through the beta Linked billing feature talks to both `auth.claude.com` and the Claude API, and it establishes its identity separately for each. Leaving the audience empty on the Claude API side usually means it differs from the **Expected audience** shown for your app, so one JWT won't serve both and you issue two. The mechanism for the authorization server is client authentication; the one for the Claude API is the federation rule of the operator service account.